A software architect is sketching a system in which several AI workers hand tasks to one another. She worries that one worker drifting from its instructions, or a bottleneck in requests to the model, could throw the whole chain out of step. She wants to know what mattered to a company that built something similar.

AES, a global energy company, built a multi-agent framework, meaning several AI agents that each handle part of a job, to automate safety audits with Claude on Google Cloud. Anthropic's case study names two qualities that mattered. Claude's ability to follow instructions precisely was essential for the framework. Its support for higher API call volumes enabled better synchronization of AES's agent system. Both points match the architect's worries: agents needed to do exactly what they were told, and the system needed enough calls to keep its agents coordinated.